A team wants the key behind its stored Claude data to live in the team's own cloud, where the team can rotate it, audit how it gets used, and take away Anthropic's access. The feature that fits this need is customer-managed encryption keys (CMEK). The team creates the key, Anthropic uses it to encrypt certain data at rest, and control of the key remains with the team.